**Exercise: which requests record a `compliance_api_accessed` activity?**

A script sends five requests to the Claude Compliance API endpoint `GET /v1/compliance/organizations/{organization_id}/security_posture`, which returns Security posture results for one linked organization. Decide which requests meet the conditions for a `compliance_api_accessed` activity.

| # | Key | Detail | Response |
| --- | --- | --- | --- |
| 1 | Parent organization | Valid request | Results returned |
| 2 | Single organization on Claude Enterprise | Valid request | Results returned |
| 3 | Parent organization | Valid request | 503 `overloaded_error`, `posture_evaluation_failed` |
| 4 | Parent organization | No `anthropic-version` header | 400 |
| 5 | Parent organization | Query parameter added | 400 |

**The rule.** With either kind of key, a request records one activity once it has passed the key, scope, and version checks and carries no query parameter. Success is not among the conditions.

**Answers.** Requests 1 and 2 qualify, one activity each. Request 3 qualifies as well: it cleared all three checks without a query parameter, and the activity is recorded even though the result could not be produced. Request 4 stops at the version check and request 5 has a query parameter, so neither meets the conditions. A key that lacked both `read:compliance_org_data` and `read:org_audit` would likewise fail the scope check. The total is three.

**Follow-up.** Which field identifies the organization in all three activities? It is `url`, which names the organization read. The `organization_uuid` field cannot do that job for requests 1 and 3, where it is `null` because the key belongs to the parent organization.